A travel agency's in-house developer, Tomás, built a chat tool in which staff see a prompt that a connected itinerary server wants sent to the model, with Approve and Deny buttons. He is stuck on the Deny path and wonders what he owes the server once an agent clicks it.

The feature involved is Sampling in the Model Context Protocol (MCP), which lets a server request a model completion through the client while a human keeps the ability to refuse. In protocol version `2026-07-28`, a user's refusal needs no follow-up: Tomás's client need not replay the initial call with an error message. The `InputRequiredResult` pattern leaves the server not waiting for a response.

That same version deprecates Sampling. It stays in the specification for at least twelve months after the revision's release, new implementations SHOULD NOT adopt it, and existing ones SHOULD migrate to LLM provider APIs.